**Where `BetaAutoResumeMiddleware` does not apply**

`BetaAutoResumeMiddleware`, the Anthropic Python SDK middleware that sends follow-up requests to finish turns that stop early, leaves three kinds of request alone: requests that set `thread` themselves, calls to `count_tokens()`, and batches. Having the middleware on the client changes nothing for them.

If one of these requests needs the `resumption-2026-10-08` beta, pass that beta name yourself in the `betas` parameter.